To predict a marketplace charge for Claude, begin with Anthropic's ordinary model pricing table, since the same standard per-model, per-feature rates apply. Claude Sonnet 4.6 output is listed at $15 per million tokens, so two million output tokens rate at $30. Subtract any negotiated discount from that dollar figure, then divide by $0.01 USD. With no discount the result is 3,000 Claude Consumption Units (CCUs). Anthropic follows this rate, discount, convert sequence on both Claude Platform on AWS and Claude in Microsoft Foundry.